**Q: My app's session list is getting long. Is there a way to put old sessions aside without deleting them, and to bring them back later?**

The Claude Agent SDK for TypeScript has had functions for this since version 0.3.325. That release added `archiveSession()`, which archives a session, and `unarchiveSession()`, which reverses it. It also added an `archived` field to the sessions that `listSessions()` and `getSessionInfo()` return. Your app can read `archived` on each session from `listSessions()` to decide what to show in the main list, or check it for a single session through `getSessionInfo()`. Removing a session is a separate function, `deleteSession()`. An app on a release earlier than 0.3.325 has to upgrade to get the two archive functions and the field.